Shutting down a possibly compromised MCP tunnel (a Claude Platform research preview feature) on Docker Compose takes an extra flag:

```bash
docker compose down --timeout 0
```

Routine decommissioning leaves the flag off and runs plain `docker compose down`. No such distinction exists for a stack installed with Helm, where either situation is handled by `helm uninstall mcp-tunnel -n mcp-tunnel`.